Planning a trip draws on several kinds of capability: flights, hotels and itineraries, climate data and forecasts, and the traveler's schedule and communications. An AI travel planner can obtain each group from a separate specialized program, for instance a Travel Server, a Weather Server and a Calendar/Email Server, and use all three through one unified interface. Connecting multiple servers to a single application in this way is supported by the Model Context Protocol (MCP).